**I changed `host` in `mcp.run` so my Python MCP server is reachable from outside. Are the Host and Origin checks still on?**

Not unless you configure them. The Model Context Protocol (MCP) Python SDK checks neither the `Host` nor the `Origin` header if you change `host` and leave out `transport_security`. Pass `mcp.run` both `host` and a `TransportSecuritySettings` object as `transport_security`, with its `allowed_hosts` and `allowed_origins` set.

```python
from mcp.server.transport_security import TransportSecuritySettings
```

The entries follow three rules. A host must match the `Host` header exactly, including the port if the header has one. An origin must include its scheme. An entry that ends with `:*` accepts any port.